**Q: After I send a delete request for a chat file in the Compliance API, how do I know it worked? Should I expect an empty reply?**

Expect a body. A successful call to `DELETE /v1/compliance/apps/chats/files/{claude_file_id}` in the Claude API's Compliance API returns HTTP 200 with JSON like this:

```json
{
  "claude_file_id": "claude_file_xyz789",
  "id": "claude_file_xyz789",
  "type": "claude_file_deleted"
}
```

The `claude_file_id` field names the file that was deleted. The `id` field repeats the same value but is deprecated, so read `claude_file_id`. The optional `type` field is a constant string, `"claude_file_deleted"`, that confirms the deletion. Once you see this response, the file has been permanently removed and the operation cannot be undone.